**SSH sessions and app previews in Claude Desktop**

An SSH session in Claude Desktop's Code tab runs Claude on a remote machine, and in it Claude doesn't have the Browser pane's tools. As a result, Claude can neither open the app in the pane nor auto-verify its changes. The pane's **Dev servers** menu is missing in these sessions, and so are any configured preview servers. Viewing the app is a manual job: start its server on the remote machine, then forward the server's port to the local computer.